Mei, a technical writer at a tutoring company, is drafting a runbook for the engineers on call. She wants to show them what the names of the different caps on Claude usage look like, so they can recognize one when they see it.

Those names appear in the `type` field of `BetaOrganizationRateLimitValue`, an object in the Claude API's beta organization reference for rate limits. The field is a string naming the limiter type, and the reference gives two example values:

```
requests_per_minute
input_tokens_per_minute_cache_aware
```

Both are lowercase with underscores, and Mei should copy them exactly, including the `_cache_aware` ending on the second. They are offered as examples, so her runbook should label them that way and avoid presenting them as the full list. Each `type` is paired with a `value` field, a number holding the configured limit value for that limiter type.